**One summary, one new turn, nothing older**

After eighty turns on Claude Opus 5.5, a client sends a request containing only a summary, written as an ordinary user message, and the user's latest input. The Claude API's preserved-thinking check cannot fail on earlier reasoning, as none is present. The summary might cover all eighty turns or just the final twenty with the rest dropped; either works so long as no content older than the summary goes out word for word. This recommended client-side shape is called simple compaction.